**`session.*` event types on Amazon Bedrock**

The `session.` prefix covers twelve event types in Managed Agents sessions on Amazon Bedrock (beta), all usable in the `types[]` filter of List Events:

- General: `session.error`, `session.updated`, `session.usage`, `session.thread_created`
- Session status: `session.status_running`, `session.status_idle`, `session.status_rescheduled`, `session.status_terminated`
- Per-thread status: `session.thread_status_running`, `session.thread_status_idle`, `session.thread_status_rescheduled`, `session.thread_status_terminated`

The same four status words appear at the session level and at the thread level.